**One hub for project tracking and for leads, contacts and deals**

Campaign and event planning, milestone, dependency and workload tracking, approval workflows, request intake, and status updates shared across projects and portfolios are the jobs of a task tracker and project tracking hub. Managing leads, contacts and deals is the job of a CRM, a customer relationship management system. The monday.com listing in the Claude marketplace says that teams made up of both people and agents do all of this in monday.com.